**One service, two credentials: GitHub in a PR-opening agent**

It is easy to assume that a Claude Managed Agents agent working only with GitHub needs a single secret. If it both mounts a repository and opens pull requests, it connects in two ways, and each has its own credential. The GitHub MCP server, which provides `create_pull_request`, gets a vault credential made with `vaults.credentials.create()`. The mounted files come through `github_repository`, and that mount is given an `authorization_token`.